**Settings block for the self-hosted test capture hook**

This block registers the end-to-end capture script as a Claude Code Stop hook. Merge it into `~/.claude/settings.json` on the host of a test runner for a self-hosted environment (public beta, Team and Enterprise plans):

```json
{
  "hooks": {
    "Stop": [
      {
        "hooks": [
          {
            "type": "command",
            "timeout": 10,
            "command": "\"$CLAUDE_CONFIG_DIR/hooks/e2e-stop-hook-capture.sh\""
          }
        ]
      }
    ]
  }
}
```

The entry is a `command` hook with a `timeout` of 10, and it locates the script through `$CLAUDE_CONFIG_DIR`.